**The complete resilient bot in the Zoom plugin's RTMS example**

The `main()` function of the complete resilient bot, in the Zoom plugin of Anthropic's knowledge-work-plugins repository, runs a Real-Time Media Streams (RTMS) bot in five steps. It optionally triggers RTMS via REST API, waits for the `meeting.rtms_started` webhook, connects with `ResilientRTMSConnection`, passes each `mediaWs` message through `parseMediaFrame` and `processMediaFrame`, and handles graceful shutdown.

```javascript
await triggerRTMSStart(MEETING_ID);
const rtmsInfo = await waitForRTMSWebhook(MEETING_UUID);

const rtms = new ResilientRTMSConnection(rtmsInfo, config);
await rtms.connect();

rtms.mediaWs.on('message', (data) => {
    const frame = parseMediaFrame(data);
    processMediaFrame(frame);
});
```